**First project on Claude Managed Agents, using Python. How can I make sure a demo next month runs on the exact agent setup I tested today?**

Pin the session to the agent version you tested. Each update that changes an agent creates a new immutable version, and a session can name one explicitly with an object reference:

```python
session = client.beta.sessions.create(
    agent={"type": "agent", "id": "agent_abc123", "version": 3},
    environment_id=environment_id,
)
```

That session uses version 3, your known-good configuration, regardless of later updates to the agent.

The other two ways of writing the reference don't pin anything. Leaving `version` out of the object, or passing the plain string `agent="agent_abc123"`, resolves to the latest version at the moment the session is created, which might be newer than the one you tested.